# Structured code review with `ReportFindings`

A code review can be delivered as paragraphs of text or as data. Claude Code's `ReportFindings` tool, whose input type is part of the TypeScript Agent SDK, takes the second approach: Claude passes a structured `findings` list, and Claude Code renders it instead of printing the findings as text. The tool requires Claude Code v2.1.196 or later.

## The list

The most severe finding comes first. One call holds no more than 32 findings. When no finding survived the review, the array is empty.

## The core of a finding

Every finding must say where the problem is, what it is, and how it causes harm. `file` gives the path relative to the repository. `summary` states the defect. `failure_scenario` spells out the concrete inputs and state that end in a wrong output or a crash. A finding may also carry `line`, the line it anchors to, counted from 1.

```typescript
const input = {
  level: "high",
  findings: [
    {
      file: "src/cart.ts",
      line: 42,
      summary: "Average price divides by the item count without a zero check",
      failure_scenario: "An empty cart has a count of 0, so the page shows NaN as the average",
    },
  ],
};
```

## The reported effort level

The optional `level` field accepts `"low"`, `"medium"`, `"high"`, `"xhigh"` or `"max"`. It records the effort level that Claude reports for the review. Claude Code makes no comparison between this value and the level the review really ran at, so the `"high"` in the example above may not match the actual setting.